**Dollar signs in a multi-line system prompt**

A prompt containing something like `$TOTAL` should not be rewritten by the shell on its way into an agent definition. Quoting the heredoc delimiter prevents that by switching off shell expansion for the body given to Anthropic's `ant` CLI. The same block can also carry a `tools:` list before the closing line.

```sh
ant beta:agents create <<'YAML'
name: Research Agent
model: claude-opus-5-6
system: |
  You are a research assistant.
  Report each sum as $TOTAL.
YAML
```

Agents are a beta resource of the Claude API, hence the `beta:` prefix.